`session_rate_limited_error` is the error type on a deployment run record when a trigger of a Claude Managed Agents (beta) scheduled deployment is rate-limited while creating its session. The failed run is recorded immediately and is not retried; the cron schedule tries again at its next occurrence. Rate limits on API calls made inside a session are a separate matter, handled by the session itself.